**How do I tell an MCP server which prompt I want argument completions for?**

Use a `PromptReference`, the type that identifies a prompt in the Model Context Protocol (MCP) 2026-07-28 schema. It can serve as the `ref` parameter of a `completion/complete` request, which a client sends to ask the server for completion options.

```ts
interface PromptReference {
  name: string;
  title?: string;
  type: "ref/prompt";
}
```

Both `type` and `name` are required, and `type` must be the literal string `"ref/prompt"`. The `title` string is optional. A reference to a prompt called `code_review` needs only the two required fields:

```json
{ "type": "ref/prompt", "name": "code_review" }
```

Place that object under `ref` in the request's `params`, next to the `argument` being completed.